Gideon maintains an internal catalog of the external calls that his university's IT systems make. For each call he records its maturity and the name of what comes back. A new entry covers removing access groups from the university's Claude Enterprise organization, and both columns are still blank.

The call is the Claude API's Delete RBAC Group endpoint, `DELETE /v1/organizations/rbac_groups/{rbac_group_id}`, where RBAC means role-based access control. It is documented in the beta section of the Claude API reference, so Gideon marks the entry as beta. For the return type he writes `BetaDeletedRBACGroup`, the object that the endpoint returns. In the notes column he adds the endpoint's two conditions: the RBAC Groups API is limited to Claude Enterprise organizations, and identity-provider groups with source type `"scim"` cannot be deleted via the API while a directory is connected.